The no-gap procedure is a way of applying a change to a Claude Enterprise MCP tunnel that keeps a single Docker Compose host serving during an upgrade. Otherwise, the regular procedure for applying the change is used. Kubernetes installs have a requirement at this step: deploy with the new release's chart version and digest, and record both values, because later changes need them.